**Component limits on project-scope plugins**

Project-scope plugins, the Claude Code plugins checked into a repository, face extra restrictions on components that run code, beyond the workspace trust check needed to load them at all. Each MCP server such a plugin declares goes through per-server approval, the same approval used for servers in a project `.mcp.json`. Background monitors in a project-scope plugin do not load.